`response_inclusion` has limited reach in the Claude API's web fetch tool, where it is available from `web_fetch_20260318`. No value of it, `"excluded"` included, hides the result of a fetch that Claude called directly, or a result belonging to a code execution call that paused before it completed. The API returns both kinds in full, because the developer needs them to send back in the next request.